# How to Adapt Orchestrator-Workers to Your Own Domain

The Claude Cookbook recipe "Orchestrator workers" (December 19, 2024) shows a Python system in which an orchestrator LLM divides a task into subtasks and worker LLMs complete them. Its example writes marketing copy, but the pattern is easy to apply elsewhere by changing the prompts. Suppose you want it to draft documentation instead.

**Step 1: Rewrite the orchestrator prompt.** Modify it so that it guides task decomposition for your domain. For documentation, describe what a useful division of the work looks like, and leave the actual choice to the orchestrator, since determining the best approach for each unique input is its job. Give this step the most care: the orchestrator might not break tasks down optimally, so prompt engineering is critical.

**Step 2: Adjust the worker prompts.** Add domain-specific instructions. Each worker receives the original task, its own subtask type and description, and any additional context, so the prompt should say how to write documentation from those inputs.

**Step 3: Add context parameters.** Pass in the information that matters to your application, such as the intended readers in this documentation example.

**Step 4: Choose models by role.** The orchestrator and the workers do not have to share a model. To optimize cost against quality, the recipe suggests considering Claude Opus for the orchestrator and Claude Haiku for the workers. It names the two model families without specifying versions.

After these changes, try several different inputs and read the subtasks that the orchestrator proposes for each. If the breakdowns are weak, return to Step 1.